**`SELF_HOSTED_RUNNER_POST_TURN_SETTLE_MS`**

`SELF_HOSTED_RUNNER_POST_TURN_SETTLE_MS` caps a wait that occurs when a Claude Code self-hosted runner reaches its `--retire-at` time with a session mid-turn. The runner lets the turn finish, then waits for the session's process to report the turn's end to Anthropic, for no longer than this value, and then releases the session. The wait did not exist before v2.1.280, when release happened as soon as the turn finished. Self-hosted environments are in public beta on Team and Enterprise plans.